# Annotated Python: deciding whether to resend a transcript page request

The function below takes the status, headers and parsed JSON body of a failed response from one Claude Platform Compliance API endpoint, `GET /v1/compliance/apps/sessions/local/{session_id}/messages`, which reads the transcript of a session that ran on a user's machine. It handles 429 and 500 and passes everything else on.

```python
def next_step(status, headers, body, attempt):
    backoff = min(2 ** attempt, 60)  # attempt 0 waits 1 second
    details = body.get("error", {}).get("details") or {}
    wait = int(headers.get("retry-after") or backoff)

    if status == 429 and details.get("error_code") == "transcript_read_server_busy":
        return "resend_unchanged", wait
    if status == 429:
        return "rate_limited", wait
    if status == 500 and headers.get("x-should-retry") == "false":
        return "stop", None
    if status == 500:
        return "retry", backoff
    return "handle_elsewhere", None
```

The first branch exists because this endpoint alone can report that the server is busy reading large transcripts. That might happen on a page of a very large session, whichever `order` is used. Status 429 and type `rate_limit_error` match ordinary throttling, so the error code is tested and the message, which might be reworded, is ignored. The response does not mean that the organization exceeded any request budget.

For `resend_unchanged`, the caller sleeps for `wait` seconds and sends an identical request, with the same `page` value or with none if the original had none. It repeats this whenever the error returns. A missing `retry-after` falls back to delays that start at 1 second and double to a 60-second cap. Recurrence across runs goes to the Anthropic representative, along with the `request-id` response header.

The `stop` branch covers deterministic failures, which fail identically on each attempt. Hand-written clients and libraries that retry all 5xx responses need this check; the Anthropic SDK honors `x-should-retry: false` automatically.